The GL Reconciler managed-agent template in Anthropic's anthropics/financial-services repository is deployed in two steps. First, three environment variables are exported: `ANTHROPIC_API_KEY`, `GL_MCP_URL` for a read-only general ledger MCP, and `SUBLEDGER_MCP_URL` for a read-only subledger MCP. Second, the deploy script is run from the template's directory with the slug `gl-reconciler`:

```bash
export ANTHROPIC_API_KEY=sk-ant-...
export GL_MCP_URL=...           # read-only GL MCP
export SUBLEDGER_MCP_URL=...    # read-only subledger MCP
../../scripts/deploy-managed-agent.sh gl-reconciler
```